`computer-use-demo` is a directory in the `anthropics/claude-quickstarts` repository on GitHub. It holds Anthropic's reference implementation of the computer use tool, the Claude Platform feature that gives Claude screenshot, mouse, and keyboard control of a desktop environment. The implementation is complete and based on Docker, and it is offered as a place to get started. Its address is https://github.com/anthropics/claude-quickstarts/tree/main/computer-use-demo.